**Q: Compaction and tool-result clearing both throw away old context, so aren't they basically the same trade-off?**

They lose different things. On the Claude API, tool-result clearing (the `clear_tool_uses_20250919` context edit) drops old tool results wholesale. Nothing of a cleared result's content remains in the context window until the agent calls the tool again and re-fetches it.

Compaction (the `compact_20260112` edit) instead replaces the older conversation with a model-written summary. The substance stays available in compressed form, but verbatim detail is lost.

Take an agent that read a long review document ten turns ago. After clearing, it has a placeholder where the text used to be, plus the record that it made the call. After compaction, it usually has the document's main findings in summary form, though probably not the exact value of a particular appendix table cell.